**Watching an agent work as it happens**

Priya runs support for a furniture retailer whose returns agent is built with Managed Agents on Amazon Bedrock. She wants a wall dashboard that updates while the agent works through a case, and her developer's first idea is a timer that asks for news every few seconds.

The beta Claude API offers the Stream Events endpoint for this job. A session is one running conversation with the agent, and the endpoint delivers that session's events as server-sent events. The dashboard makes a GET request and names the session in the `session_id` path parameter:

```http
GET /anthropic/v1/sessions/{session_id}/events/stream
```

The stream carries user messages, agent messages, tool calls, errors and status changes such as `session.status_running`. The `anthropic-version` and `anthropic-beta` headers are both optional on this request.